"We never turned thinking on" is not a reason to skip response-parsing changes when adopting Claude Haiku 5.5. Unless a Messages API request sends `thinking: {"type": "disabled"}`, the model may think first, and thinking blocks may lead the response content. A parser has to find the block it wants by checking `type`, because reading by position can return a thinking block in place of the answer. The mode behind this behavior, which runs when the `thinking` field is omitted, is adaptive thinking.